A billing agent that can withdraw or transfer funds calls for one human decision per call. Server evaluation is not enough here, which rules out `auto`, and unchecked execution under `always_allow` is ruled out too. Claude Managed Agents (beta) holds calls for approval under `always_ask`, the policy to set on any tool for payments, payouts or other movement of money. If your own application implements the tool as a custom tool, it should wait for the person's approval before running anything.